Ngozi, a DevOps engineer, has been asked to containerize a Zoom meeting bot and does not want to edit the build file for every new SDK download.

The Zoom plugin (partner-built, in anthropics/knowledge-work-plugins) gives a Docker pattern for Meeting SDK Linux bots: a multi-stage build on `ubuntu:22.04`, where one stage compiles and another runs the result. The builder stage is:

```dockerfile
FROM ubuntu:22.04 AS builder

RUN apt-get update && apt-get install -y \
    build-essential cmake \
    libx11-xcb1 libxcb-xfixes0 libxcb-shape0 \
    libglib2.0-dev libcurl4-openssl-dev

COPY zoom-meeting-sdk-linux_*.tar.gz /tmp/
RUN cd /tmp && tar xzf zoom-meeting-sdk-linux_*.tar.gz

COPY . /app
WORKDIR /app
RUN cmake -B build && cd build && make
```

The wildcard in `zoom-meeting-sdk-linux_*.tar.gz` solves Ngozi's problem, since it matches an SDK archive of any version. The installed packages are marked as stable dependencies in the pattern.